Deciding when to stop reading a Claude Managed Agents stream takes more than noticing that the agent went idle. An idle session may be waiting for something from your client, and then the loop has to stay open. A plain `break` inside a TypeScript `switch` leaves only the switch, so the exit uses a label.

```typescript
const stream = await client.beta.sessions.events.stream(session.id);
loop: for await (const event of stream) {
  switch (event.type) {
    case "session.status_idle":
      if (event.stop_reason.type !== "requires_action") break loop;
      break;
  }
}
```

The waiting state appears on `session.status_idle` as the stop reason type `requires_action`.